Moody's Credit MCP closes its list of uses on the Claude marketplace with Investment Research and Market Analysis. For Investment Research, it provides data-driven assessments to evaluate relative value and risk. For Market Analysis, it is used to analyze sector trends and credit risk signals in order to assess broader market conditions.